Claude's PR Steward works on a bot's pull requests when a github.com repository lists that bot in `.claude/skills/steward/SKILL.md`. The bar for listing one is trust: include a bot only if you trust its pull requests as much as those of a teammate with write access. A mirror bot or an import bot is an example of one to omit, when its pull requests carry commits from outside contributors.